**Server-sent events (SSE) in the Claude Messages API**

Server-sent events, abbreviated SSE, are the transport for incremental responses from the Claude Messages API. A request opts in by setting `"stream": true`. Every event then carries two things: a named event type and associated JSON data. The sequence is fixed. `message_start` comes first, followed by the content blocks of the response, then one or more `message_delta` events with top-level changes to the final `Message` object, and a single `message_stop` at the end.